A developer building a recipe-recommendation app wants to poke at the Claude API between coding sessions. So far, every experiment has meant opening an editor, writing a throwaway script, running it and deleting it. She would prefer to type a command in the terminal she already has open.

Anthropic's `ant` command-line tool (CLI) fits this need, because it gives terminal access to the Claude API. Each API resource appears as a subcommand, so the Messages API is reached through `ant messages`. The tool can format output, filter responses and read input from YAML or JSON files.

After installing `ant` and signing in with `ant auth login`, she can try a prompt directly:

```bash
ant messages create \
  --model claude-opus-5-6 \
  --max-tokens 1024 \
  --message '{role: user, content: "Suggest a dinner using leeks and rice"}'
```